**Q: My guess is that scArches is always the right call once I have new single-cell data, even if my samples look nothing like the atlas or nobody has trained a model yet. Is that right?**

No. The scArches reference in the scvi-tools skill of Anthropic's bio-research plugin recommends scArches (single-cell architecture surgery) for two of the four scenarios that it lists:

| Scenario | Approach |
|---|---|
| Map query to existing atlas | scArches query mapping |
| Extend atlas with new data | scArches model surgery |
| No pre-trained model available | Train scANVI from scratch |
| Query very different from reference | Consider retraining |

Both of the cases you describe fall in the lower two rows. With no pre-trained model, the advice is to train scANVI from scratch. When the query, your new dataset, is very different from the reference, the advice is to consider retraining.